**Q: Zoom MCP endpoint URL? And which transport should I pick?**

Zoom's hosted Model Context Protocol (MCP) server can be reached over two transports, each with its own URL:

| Transport | URL |
|---|---|
| Streamable HTTP (recommended) | `https://mcp-us.zoom.us/mcp/zoom/streamable` |
| SSE (fallback) | `https://mcp-us.zoom.us/mcp/zoom/sse` |

Pick Streamable HTTP. The zoom-mcp skill in the Zoom plugin for Claude, a partner-built plugin in the anthropics/knowledge-work-plugins repository, marks it as the recommended transport and lists SSE as the fallback. Both URLs sit under the `/mcp/zoom/` path on `mcp-us.zoom.us` and differ only in the last segment, `streamable` or `sse`.